Three status codes, 400, 403 and 404, cover the errors that the Claude API returns for restricted calls from sandbox code. Creating an agent with the session organization's key gives 400, reading an agent with another organization's key gives 403, and downloading a file with another organization's key gives 404, all phased in from December 14, 2026. These are the restrictions on `limited` cloud sandboxes in Claude Managed Agents (beta, header `managed-agents-2026-04-01`). Anthropic's published tables of such calls do not name every call that the API rejects.